`onUserShareStatusChanged(pShareHelper, pUser, pShareAction)` is the `IZoomVideoSDKDelegate` callback where a Zoom Video SDK app for Windows subscribes to a remote screen share. The partner-built Zoom plugin in anthropics/knowledge-work-plugins marks this as critical: the subscription uses the `IZoomVideoSDKShareAction*` delivered in the callback, not `user->GetShareCanvas()`. When the action's status is `ZoomVideoSDKShareStatus_Start`, subscribe through its share canvas.

```cpp
void onUserShareStatusChanged(..., IZoomVideoSDKShareAction* action) {
    if (action->getShareStatus() == ZoomVideoSDKShareStatus_Start) {
        action->getShareCanvas()->subscribeWithView(hwnd, aspect);
    }
}
```